An IT trainer, Beatriz, copies a folder location from her Windows laptop, pastes it after the command for her Ruby chatbot, and the program cannot find the server script. The pasted text contains single backslashes. For Windows users of the Ruby client from the Model Context Protocol (MCP) "Build an MCP client" tutorial, the server path should use either forward slashes or escaped backslashes, meaning each backslash is doubled. Both formats work:

```bash
bundle exec ruby client.rb C:/projects/mcp-server/weather.rb
bundle exec ruby client.rb C:\\projects\\mcp-server\\weather.rb
```

Beatriz can pick either one for her class handout. If the client still cannot reach the MCP server after the slashes are fixed, she should double-check that the path is correct and that the file ends in `.rb`, `.py` or `.js` to match the server's language.